**Server-directed task creation**

Server-directed task creation is the rule in SEP-2663 (Model Context Protocol Tasks extension, created 2026-04-27) for when a task, an asynchronous handle that the client polls, comes into being. The client signals support by listing the extension in its per-request capabilities:

```jsonc
{
  // Other request parameters...
  "params": {
    "_meta": {
      "io.modelcontextprotocol/clientCapabilities": {
        "extensions": {
          "io.modelcontextprotocol/tasks": {},
        },
      },
    },
  },
}
```

For each request, the server then decides whether to materialize a task. This is the design as accepted; the current MCP specification covers later changes.